**A credential set on the builder (Anthropic Rust SDK)**

A credential set on the builder makes the Anthropic Rust SDK skip its credential search. That search is the fallback in which `build` would otherwise try the profile named by `ANTHROPIC_PROFILE`, then a workload identity from environment variables, then the active profile. With a builder credential in place, none of the three is looked up, even if `ANTHROPIC_API_KEY` and `ANTHROPIC_AUTH_TOKEN` are unset. The base URL of a profile is not used in this case either.